**CLAUDE.md in anthropics/claude-code**

`CLAUDE.md` is a file in the anthropics/claude-code GitHub repository, the repository for Claude Code, Anthropic's agentic coding tool. It describes itself as "Guidance for Claude Code and other coding agents working in this repository." Its section on security hardening for GitHub Actions says that workflow jobs calling Claude run with three protections: an egress-firewall runner that filters outbound network traffic, a network allow list of reachable hosts, and auto permission mode for Claude Code's tool calls. An agent that adds or edits a workflow in the repository is told to keep all three.